**Q: How many contracts should I gather for the commercial-legal plugin's setup, and does it want templates too?**

Both, in a set order. In Part 4 of the cold-start interview in Anthropic's claude-for-legal commercial-legal plugin, the skill tells Claude to ask first for your standard templates, meaning your own paper for the agreement types you use most. Templates show the starting position before negotiation.

Second, Claude is to ask for 5-10 recent signed agreements. More is better, and 20 gives a clearer pattern of where positions actually land. If you have fewer than five signed agreements, the request is simply to share what you can.